**Q: On the last step of adding an OAuth connector in Claude for Government, there's a checkbox about the server address, and mine lists two addresses. Why is it there?**

The checkbox appears with both **OAuth (members sign in)** and **OAuth (pre-registered app)**. It asks you to confirm that the Model Context Protocol (MCP) server address is exactly the one you intend, because members are sent to a sign-in page that the server chooses. Two addresses show up when sign-in happens somewhere other than the server itself, for example when you set a tenant ID for a Microsoft Entra app. In that case the checkbox names the sign-in address and the server address, so read both carefully before ticking it.